**Exact beta string for Enterprise Frontier Safeguards?**

Q: Reviewing a colleague's pull request. It sets up our Cloud Storage bucket through Anthropic's Admin API, and the beta header holds the same date as the version header. Is that right?

A: No, the two values differ. Enterprise Frontier Safeguards (EFS) is in beta, and its beta value is `efs-2026-10-01`. Admin API requests that set up customer-owned storage on Google Cloud Storage send it like this:

```
anthropic-beta: efs-2026-10-01
```

The version header on those requests is `anthropic-version: 2026-10-21`, so check that the dates weren't mixed up. With cURL, every request carries the beta header. The Anthropic SDKs and the `ant` CLI add it to External Storage requests (an External Storage is Anthropic's record of your bucket), but not to workspace requests that set `inference_data_privacy`.